**Q: I'm fairly new to Android work. Our Zoom meeting feature broke after the SDK version changed, and I don't know how to get back to solid ground. What's the recommended approach?**

The partner-built Zoom plugin for Claude (GitHub repository anthropics/knowledge-work-plugins) covers this in its Android troubleshooting guide for the Zoom Meeting SDK, under the heading "Version drift breakage." Its first recommendation is to rebuild against a pinned SDK version, meaning one fixed version that you have specified. It then suggests revisiting renamed interfaces in the API reference map. Once you have upgraded, the guide says to re-test three areas: breakout, raw data and advanced feature modules.